**Format of a workload authorization grant**

A workload authorization grant, signed by a self-hosted Claude Managed Agents deployment, is a JSON Web Token (JWT). The deployment sends it to an OAuth authorization server under the JWT bearer grant type defined in RFC 7523, together with the `resource` parameter, which names the MCP server, and the `scope` parameter. The JWT's `typ` header is `oauth-wag+jwt`, following the Workload Authorization Grant draft specification.